**I never set any format preference. Will outreach-composer just hand me a markdown file?**

No. The outreach-composer skill, part of Anthropic's small-business plugin, tells Claude never to default to a markdown file. Claude is to check the `Output preference` stored in the owner's `## Business context` block, a rule shared through `shared/artifact-style.md`, and deliver accordingly. The default is a visual artifact: an HTML page in the house style, with one card per prospect or sequence. Each message sits in a copy block, so you can copy any single message and send it by hand. An owner whose preference is "best for skill" also gets the visual artifact, because the copy blocks are the point.